# LatchBio in the Claude Marketplace

LatchBio is a listing in the plugins section of the Claude marketplace, found at claude.com/marketplace/plugins/latchbio. Its one-line description reads "Analyze data and launch bioinformatics workflows." What the listing provides is the Latch MCP, the component that connects Latch to Claude.

Three activities become available once that connection exists, according to the listing. A user can browse data, start bioinformatics workflows, and monitor workflow executions. The second and third activities are closely related: a workflow is what the user starts, and an execution is the run that the user then watches. The one-line description names two purposes, analyzing data and launching workflows, while the longer description adds monitoring as an activity of its own.

The listing also says what kind of pipeline the Latch MCP can run and where the user works while running it. In its words: "Run serverless bioinformatics pipelines written in Nextflow or Python without leaving Claude." That sentence carries three separate points. The pipelines are serverless. They are written in one of two named languages, Nextflow or Python. The person running them stays inside Claude to do so.

Two names appear together here and refer to different things. LatchBio is the title under which the entry appears in the Claude marketplace. The Latch MCP is what that entry offers, and it is the Latch MCP that the listing credits with browsing data, starting workflows and monitoring their executions.